Nadia maintains a Claude Code plugin that is published in a marketplace, and she has the published version installed for daily use. She is now fixing a bug in a copy on her laptop and wants to test it without first uninstalling the published one. Both copies have the same name, so she wonders which will load.

Since Claude Code 2.1.74, the local one wins. That release changed the `--plugin-dir` flag so that local dev copies override installed marketplace plugins with the same name. Nadia starts Claude Code with `--plugin-dir` pointing at her working copy, and it takes the place of the installed version.

There is one exception. If the plugin is force-enabled by managed settings, the administrator-deployed configuration, the local copy does not override it. Nadia should check for that if the marketplace version keeps loading on a company-managed machine.